**`send_to_user`: a delivery path for mid-task reports**

`send_to_user` is the name of a sample tool that lets Claude pass a message to the user through a tool call. The sample isn't specific to one model. It matters for async tools on the Claude Messages API, where the application answers a slow call with `status: "running"` and sends the outcome later. Claude can report on one finished call and then call `wait` for another. That report precedes a tool call, so on some models it may not arrive as a `text` block. Applications that must display such reports give Claude this kind of tool.